A librarian named Odile is prototyping a help desk assistant with the Claude API. She wants her program to notice that "When do you close?" and a paragraph about opening hours are on the same topic, but she can't see how a computer could calculate anything about what a sentence means.

The tool for this is a text embedding, a numerical representation of the meaning contained in some text. It converts words and sentences into a format that computers can work with mathematically. A sentence such as "I'm very happy today!" becomes a list of numbers such as 0.279 and -0.05. In a RAG (retrieval-augmented generation) pipeline, Odile creates embeddings for the patron's question and for each chunk of her documents, and semantic search uses them to find relevant chunks. She gets the embeddings from VoyageAI, the recommended provider, since Anthropic doesn't currently generate them.